**Isn't an autonomous coding agent like Devin basically autocomplete that writes more lines at once?**

Cognition CEO Scott Wu, whose company builds Devin, disagrees. In a Q&A with Anthropic he said, "The bar for an autonomous agent is fundamentally different from the bar for a code-completion tool." His reason is that users systematically under-specify tasks and hold context the agent doesn't have. According to Wu, the agent therefore has to clarify, ask the right questions back, and infer the user's intent correctly. The stakes come from the start of the work: he said a wrong starting point means the entire trajectory, the agent's whole run on the task, goes off course.